**Q: I'm new to the deal team and about to try the dd-checklist skill for the first time. What should I have ready before starting?**

Prepare answers on five points. In its scoping step, `dd-checklist` (from the private-equity plugin in Anthropic's anthropics/financial-services repository) tells Claude to ask the user for:

- **Target company**: its name, sector and business model.
- **Deal type**: platform acquisition, add-on, growth equity, recap or carve-out.
- **Deal size / complexity**: this determines the depth of diligence.
- **Key concerns**: any known issues to prioritize, such as customer concentration, regulatory or environmental matters.
- **Timeline**: when the LOI (letter of intent) or the close is targeted.

The skill places these questions first, ahead of generating any workstream checklist.